**Every spot deconvolves to one cell type. Cause?**

Over-smoothing, according to the troubleshooting table in the spatial deconvolution reference of the scvi-tools skill, which ships with Anthropic's bio-research plugin (repository anthropics/knowledge-work-plugins). Spatial deconvolution estimates cell type proportions for each spot, a measured location that can hold several cells on platforms with multi-cellular resolution. When all spots come out as the same type, the table prescribes two actions. One is to adjust the model parameters, and the table does not specify which ones. The other is to check the diversity of the single-cell reference. The counts per annotated type in that dataset can be printed like this:

```python
print(adata_sc.obs['cell_type'].value_counts())
```